**Our staging and production services use different Claude workspaces in the same organization. Can one pick up a turn that the other started, using its resumption token?**

No. In Resumable Messages (beta, header `resumption-2026-10-08`), a resumption token, the value that continues a stopped turn, can be used only by the organization and workspace that received it. Sharing an organization isn't sufficient, so send the resuming request from the same workspace.

An `available_on_other_model` token has one more restriction: it is also bound to the platform.

On Amazon Bedrock (`bedrock-mantle` and `bedrock-runtime`), the scope is defined differently. There the AWS account takes the place of the organization and the workspace, so only the account that received the token can use it.